**Q: Custom model ID that Claude Code doesn't recognize. After updating, sessions get auto-compacted where they used to keep growing. Why, and can I undo it?**

This was a deliberate change in Claude Code 2.1.223 (August 6, 2026). Auto-compact, which compacts a conversation automatically, was changed to keep sessions on unrecognized model IDs within the context window that Claude Code assumes for them. Before that version, such sessions could grow past the assumed window. To restore the previous behavior, set this variable:

```
CLAUDE_CODE_DISABLE_UNKNOWN_MODEL_WINDOW_ENFORCEMENT=1
```

With it set to `1`, a session on an unrecognized model ID is again allowed to grow beyond the assumed context window.